**Q: I believe the Common Room watchlist skill caps each query at 50 rows. Correct? And what happens to the overflow?**

Correct. The skill fetches at most the top 50 rows per query, sorted by the seller's lead score, since Organization can't sort by date. Without a score, Claude is told to say that the rows aren't ranked.

Each query also adds `"recordCount"` to its properties, which returns the total number of matches. When more rows match than were fetched, the skill says how many were left out and offers to narrow the watchlist, either to one segment or to only the accounts the seller owns.